A freelance grant writer has installed the Claude desktop app and opened Claude Cowork for the first time. Before he types a request, he wonders what he ought to set up.

Anthropic's Claude Cowork product guide lists three things to do on that first visit. The first is to connect apps, which means authenticating the MCP connectors he uses most, such as Gmail or Drive. The second is to review the permissions model, which he can adjust for each chat or in his settings. The third, marked optional, is to grant folder access. Claude Cowork sees no files until a folder is explicitly connected, but he can skip this step for now, because he will be prompted the first time he asks it to work with files.